`multiagent` is the agent field that turns on dynamic workflows in Claude Managed Agents (beta), letting the agent write programs that run many agents in phases. Its value is:

```json
{"type": "multiagent_20261001", "workflows": {"type": "enabled"}}
```

Leaving out `workflows` gives the same result, since that type defaults it to enabled, but writing it out is the recommended form. The type needs the `managed-agents-2026-04-01` beta header, which the SDK sets automatically on `client.beta.agents.*` calls. On Amazon Bedrock the field takes only the older `coordinator` type, which can't start workflow runs.